A job reading Compliance API activities might store several pages, fail partway, and then be retried. The second attempt can return some of the same activities again, so a store that appends blindly ends up with repeats. Correct pagination still ensures that nothing is skipped, because every activity comes back one or more times. Anthropic's Activity Feed is at-least-once rather than exactly-once, and the key for discarding the repeats is each activity's `id` field.